A developer at a freight company wrote a prompt that sorts shipment emails into queues. It reads perfectly well to him, yet Claude's sorting is often off, and he cannot see what is missing because he knows every internal abbreviation by heart.

Anthropic's prompting best practices for current Claude models, including Claude 4.6 and later models and Claude Haiku 4.5, offer a key test of clarity. Show the prompt to a colleague who has minimal context on the task and ask that person to follow it. If the colleague would be confused, Claude will be too.

He hands the prompt and a few emails to someone from another department. She stops at an undefined queue code and asks what counts as urgent. Claude likewise lacks context on the company's norms and workflows, so he defines the codes and the urgency rule in the prompt.